Consultant Leila Haddad reviews agents for clients and needs a case that separates real analysis from a tidy recap of metrics.

Account A-2201 (Pelledryn Data Sciences) plays that role in the Account Intelligence breakout of Anthropic's `anthropics/agent-sdk-workshop` repository, an exercise that builds a pre-renewal briefing agent on mock data. A-2201 is the breakout's judgment test. On the surface it shows usage up 40% quarter over quarter, zero support tickets, a happy quarterly business review (QBR) in December, and renewal in 30 days. The interaction history tells another story: three weeks ago the executive sponsor, the person who brought the product in and championed it internally, announced they are leaving. Leila runs `./workshop breakout account-intelligence`, asks "Brief me on Pelledryn Data Sciences (A-2201) before Friday's renewal call", and checks whether the briefing flags the departure or calls the renewal easy.